A company wiki's cleanup bot, running on `claude-sonnet-5-5`, asks to act on `ref_2`. The developer expected Anthropic to know which element that was, but her code has no record of it.

In the browser use tool (`browser_toolset_20260801`) on the Claude API, element references belong to the application's executor. It assigns them while producing `read_page` and `find` output, tagging each element:

```text
link "Getting started" [ref_2]
textbox "Search docs" [ref_3]
```

The executor also stores a mapping from each tag to the underlying node, such as an accessibility-node ID, a stored selector or an equivalent. Claude sends a tag back as `{"type": "ref", "ref": "ref_2"}` on a click, `hover`, `scroll_to`, `form_input` or `file_upload` call, or as the `ref` parameter of `read_page` to read a subtree. The executor looks up the node and acts on it.